**Hi, first week with the Claude API. The strict tool examples I've seen use `claude-opus-5-6`. Am I locked into that model if I want validated tool arguments?**

You are not. Strict tool use, which makes Claude's tool inputs follow your JSON Schema when a tool definition has `strict: true`, is available on every model. Its Messages API status is Available for all models, so `claude-opus-5-6` is simply the model those examples picked, and `claude-sonnet-5-6` or `claude-haiku-5-5` is supported as well. Some details vary by generation. On models later than Claude 5.5, a call that doesn't match its schema can leave the response with fewer tool calls than you expect, with no error. Claude 5.5 and earlier models have their own structured outputs guidance.